**A colleague told me that Anthropic's sales team had Claude Cowork score thousands of accounts overnight. Is that accurate, and what came out of it?**

Your colleague has it right. According to Anthropic's webinar "How Anthropic's sales team run their week with Cowork," an overnight Claude Cowork workflow scored 4,000 accounts so that account executives (AEs) knew where to focus. The output of this account-scoring routine is an interactive dashboard, which sales reps prospect from. Travis Bryant and Brittney Tong of Anthropic's sales team are the speakers in the webinar, which is available on demand.